**Q: We've been pushing a per-user Claude Code policy through HKCU on Windows. If I deploy new managed settings for Claude Desktop on third-party, the two just stack, don't they?**

They don't stack. New Claude Code managed settings on Windows, such as `C:\Program Files\ClaudeCode\managed-settings.json` or the `Settings` value under `HKLM\SOFTWARE\Policies\ClaudeCode`, take the place of the per-user policy under `HKCU\SOFTWARE\Policies\ClaudeCode`. Before you deploy, go through that per-user policy, pick out the keys you still need, and copy them into the new settings along with the key you set out to add.